`list_prompts` is the method that a Python MCP (Model Context Protocol) client implements to retrieve every prompt available from an MCP server. A prompt is a server-defined set of user and assistant messages. The client method awaits the session's own `list_prompts` method and returns the `prompts` array from the result:

```python
async def list_prompts(self) -> list[types.Prompt]:
    result = await self.session().list_prompts()
    return result.prompts
```

The return type is a list of `types.Prompt` objects.